Yusuf approved everything he could during a trial run of his daily triage job, yet it halts at the same step every day. The prompt comes from a tool on an MCP server he connected, and it shows no "always allow" choice.

In Claude Code Desktop scheduled tasks, MCP (Model Context Protocol) tools marked `requiresUserInteraction` prompt on every call and don't offer an always-allow option. The usual preparation of clicking **Run now** and selecting "always allow" for each prompt can't cover them, so runs that call these tools stall each time.

To let a stalled run continue, Yusuf opens the task's detail page, clicks the run's row in **History** and answers the prompt in that session. A task meant to finish unattended has to avoid calling such a tool. Local scheduled tasks require Claude Desktop 1.1.5368 or later.